**My UI shows a "consulting advisor…" spinner. Which event should swap it for "advice received": thread terminated?**

Use `agent.thread_message_received`. In Claude Managed Agents (beta), a consultation with the advisor model runs in a thread named `anthropic.advisor`, and the events typically come in this order:

1. `session.thread_created`
2. `session.thread_status_running`
3. `agent.thread_message_received`, which is the advice
4. `session.thread_status_idle` with `stop_reason: end_turn`
5. `session.thread_status_terminated`

That order is typical but not guaranteed, and the advice can land after the idle or terminated event. Those two events tell you about the thread's state and don't prove that delivery has happened. Show "advice received" only when `agent.thread_message_received` arrives with `from_agent_name` equal to `anthropic.advisor`.